**Q: Honest question from someone new to this. Setting up prompts, examples and evals for summarizing documents with Claude looks like a lot of work. What do I actually get back for it?**

You get time for decisions. The Claude Cookbook guide "Summarization with Claude" (August 2024) presents the payoff of a methodical approach as the speed and efficiency that Claude showed in the guide's examples, which lets people spend their time on the real decision making. Legal documents, the guide's focus, are often long and tedious to read because of fine print and terminology. The guide pairs this benefit with a realistic standard: you measure the summaries against how well you could do the same complex task yourself, not against 100% accuracy.